`BetaFederationRule` is the Claude API's beta object for a federation rule, an authorization rule that binds an external OIDC identity to Anthropic. The rule evaluates its match conditions and mints an OAuth access token for the resolved target. It is the object returned by the Archive Federation Rule endpoint, and once a rule is archived, token exchange through it stops.